**Q: What transport does Zoom's remote MCP server use? Any stdio option? Which clients?**

Streamable HTTP/SSE. That is how the Zoom remote MCP server is consumed, according to the "APIs vs MCP Routing" guide in the partner-built Zoom plugin for Claude, published in Anthropic's `knowledge-work-plugins` repository.

On stdio, the guide is tentative: a local stdio mode may be available depending on client setup. Remote Zoom MCP routing, however, assumes HTTP/SSE transport, so plan around that for the remote server.

For clients, the guide names Claude and VS Code MCP-capable tooling as typical supported MCP clients. It presents those as typical examples and does not say the list is complete.